Omar is on call for a webinar company when reports arrive about its embedded Zoom calls. One customer's camera will not turn on, another sees an error that mentions SharedArrayBuffer, and a third hits errors between domains. He needs a first step for each.

The troubleshooting table in the "Web SDK Embedding" guide of the Zoom plugin, a partner-built Claude plugin in Anthropic's knowledge-work-plugins repository, matches each symptom to a fix:

| Issue | Solution |
|---|---|
| Camera/mic blocked | Check `allow` attribute |
| SharedArrayBuffer error | Add COOP/COEP headers |
| Cross-origin errors | Configure CORS properly |

The `allow` attribute sits on the iframe, and the guide's minimal value is `camera; microphone; display-capture`. COOP and COEP are the response headers `Cross-Origin-Opener-Policy: same-origin` and `Cross-Origin-Embedder-Policy: require-corp`. For the third report, Omar reviews his CORS configuration.